**Starting a session with a data file already in place**

*Our analysts export a spreadsheet each morning, and I want a Claude Managed Agents session to work on it. Is it one API call?*

It takes two. First upload the file through the Files API, which gives you a file ID. Then reference that ID in the `resources` array when you create the session, next to `agent` and `environment_id`. In TypeScript:

```ts
const file = await client.beta.files.upload({
  file: fs.createReadStream("data.csv"),
});

const session = await client.beta.sessions.create({
  agent: agent.id,
  environment_id: envId,
  resources: [
    { type: "file", file_id: file.id, mount_path: "/data.csv" }
  ],
});
```

The `mount_path` is optional and is rooted under `/mnt/session/uploads/`, so this file appears, read-only, at `/mnt/session/uploads/data.csv`.